The skills reference of the claude-automation-recommender skill, in the claude-code-setup plugin for Claude Code, attaches a note to the skills it lists: "These are common patterns. Use web search to find skill ideas specific to the codebase's tools and frameworks." The listed skills are therefore common patterns only, and Claude is told to search the web for ideas that fit the particular tools and frameworks a codebase uses.